**SEP-994 and the Communication Framework of the MCP Community**

The Model Context Protocol (MCP) is an open standard built by a community of contributors, and that community has written rules for where it talks and how it keeps track of what it decides. Those rules come from SEP-994, titled "Shared Communication Practices/Guidelines." A SEP is one of the project's numbered design documents. This one has the type Process, was created on 2025-07-17 by @localden, has no sponsor, and is tied to pull request #1002. It covers three subjects: the official channels for contributor communication, guidelines for using them, and processes for documenting decisions.

Four needs of a growing community motivated the work. Consistency means that every contributor knows where and how to communicate. Transparency means that project decisions are visible and accessible. Efficiency comes from steering each discussion to the channel best suited to it. Security calls for proper processes for handling sensitive issues.

SEP-994 introduces new processes for people and leaves existing protocol functionality as it was. The guidelines that resulted from it are published at https://modelcontextprotocol.io/community/communication.

Readers also need to understand its status. SEP-994 is Final, and it is kept as a historical record of the design as accepted. Changes made to the protocol after finalization do not appear in it. Anyone looking for authoritative requirements should consult the current MCP specification and its changelog.